# Case Study: A Managed Agents Project on Claude Platform on AWS Without `ant`

A Python team building on Claude Managed Agents through Claude Platform on AWS found an `ant` CLI older than 2.18.0, below the minimum for `ant apply`.

**The route they were offered.** After an upgrade, they would set `AWS_REGION` and `ANTHROPIC_AWS_WORKSPACE_ID` instead of running `ant auth login`. (Claude Models on Google Cloud (Anthropic managed) also replaces `ant auth login`, with its own steps and the latest `ant`.) The team declined, which is one of two grounds for the SDK fallback. The other is that `ant` cannot be installed.

**The fallback.** Using the AWS platform's own client, as a Google Cloud project would use its own, they wrote a script labeled `# ONE-TIME SETUP - run once, save the IDs`. It calls `environments.create()` before `agents.create()`.

**Runtime.** Each conversational invocation loads those IDs, calls `sessions.create(agent=AGENT_ID, environment_id=ENV_ID, async_tools={"type": "enabled"}, resources=[...], vault_ids=[...])`, prints `https://platform.claude.com/workspaces/default/agents/sessions/{session.id}` with their workspace slug replacing `default`, smoke-tests where needed, opens the stream, sends the kickoff and loops. Had setup shared that script, `if not os.getenv("AGENT_ID"):` would have guarded it, since an unguarded `agents.create()` produces a new agent per run, the top anti-pattern.

**Adding a schedule.** A deployment is part of setup, and deployments are newer than the rest of Managed Agents, so they tested the installed SDK:

```python
hasattr(client.beta, "deployments")
```

`True` allows `deployments.create()` with `schedule`, `initial_events` and `async_tools` once the agent and environment IDs exist. `False` calls for raw `POST /v1/deployments` with the `managed-agents-2026-04-01` beta header. CLI users check `ant beta:deployments --help`, and `ant apply` users write `deployments/<name>.md`, naming the agent and environment by path (a reused environment by `env_...` ID).